A property-listing company calls the Claude API from four codebases: Python, TypeScript, Ruby and PHP. Each one asks for fast replies and lists a backup model for declined requests, and each needs to blank out the speed for that backup.

The setting is a `null` speed on the fallback entry, the item that names a model to retry on after a refusal. Every SDK has its own form.

Python:

```python
{"model": model, "speed": None}
```

TypeScript:

```typescript
{ model, speed: null }
```

Ruby:

```ruby
{model: model, speed: nil}
```

PHP:

```php
BetaFallbackParam::with(model: $model)->withSpeed(null)
```

In client-side fallback, where SDK middleware does the retry, `null` is the value to set on each entry of a fast mode request. In server-side fallback, `null` gives standard speed with the `server-side-fallback-2026-07-01` beta and counts as not set with `server-side-fallback-2026-06-01`.